Members of a virtual book club say that voices keep breaking up even though the picture looks fine. Amara, who built the club's web page, wants to log sound measurements separately from the video ones. In the Zoom Video SDK for Web, the `audio-statistic-data-change` event provides a payload with `data` and `type`. The `data` object includes `bitrate`, `avg_loss` (packet loss) and `jitter`. The Zoom plugin for Claude shows a logging handler in its event-handling guide:

```javascript
client.on('audio-statistic-data-change', (payload) => {
  const { data, type } = payload;
  console.log('Audio stats:', {
    bitrate: data.bitrate,
    packetLoss: data.avg_loss,
    jitter: data.jitter,
  });
});
```

The label `packetLoss` belongs to the log output only; the field that Amara reads from the payload is `data.avg_loss`. Video figures come from a separate event, `video-statistic-data-change`.